**`agent_toolset_20260401` in a Get Session response**

`agent_toolset_20260401` is the type of the toolset in `agent.tools` in the example Managed Agents session returned by the Claude API's beta Get Session endpoint. The toolset has a `configs` array, empty in the example, and a `default_config` that sets `enabled` to `true` and the permission policy to `always_ask`.

```json
"tools": [
  {
    "configs": [],
    "default_config": {
      "enabled": true,
      "permission_policy": {
        "type": "always_ask"
      }
    },
    "type": "agent_toolset_20260401"
  }
]
```